**How many streaming APIs does the Anthropic Python SDK have?**

*Quick one. I've spotted both `messages.stream` and `stream=True` in Claude examples. Is one of them a leftover?*

Both are valid, and they sit at different levels. `client.messages.stream()` is the recommended helper: it accumulates state as the response arrives and exposes `text_stream` and `get_final_message()`. `client.messages.create(..., stream=True)` is the low-level route: it hands back a raw event iterator, uses less memory, and does not accumulate a final message.

```python
# recommended helper
with client.messages.stream(model="claude-opus-5-6", max_tokens=64000,
        messages=[{"role": "user", "content": "Write a haiku"}]) as stream:
    for text in stream.text_stream:
        print(text, end="", flush=True)

# low-level
for event in client.messages.create(model="claude-opus-5-6", max_tokens=64000,
        messages=[{"role": "user", "content": "Write a haiku"}], stream=True):
    print(event.type)
```

Pick the second when raw events are all you need and lower memory use matters.